**I'm nervous about this. If someone moves from Claude Desktop on our cloud provider to Claude Enterprise, is the old data wiped? And could the migration start before I'm ready?**

Neither happens. The old data belongs to Claude (third-party), which is the name for the Claude Desktop app on your cloud provider, and the migration to Claude Enterprise never changes or deletes it. Timing is under the administrator's control too: nothing migrates until you turn the migration on. After you change the configuration, a user's work migrates when they sign in to Claude Enterprise on the same computer, and the Claude (third-party) data remains as it was.